**Giving a folder's audience access to an artifact**

When the people who should see your Claude Code artifact (an interactive page on claude.ai) already have access to a folder, placing the artifact there lets all of them open it. The folder's owner and its editors also gain the ability to change the page. This requires a Team or Enterprise plan, and you must be the folder's owner or one of its editors. Make the move at claude.ai/artifacts, the Artifacts page, which you have if claude.ai chat is usable for you.